An argument value like `{"location": "Paris"}` reaches the caller as the `input` object of a `tool_use` block, the content block for a tool call in the Claude Messages API. The model, here `claude-opus-5-6`, fills in "Paris". The developer declared the `location` key beforehand, giving it a string type, the description "City name" and a place in `required`. That declaration is the tool's `input_schema`:

```json
"input_schema": {
  "type": "object",
  "properties": {
    "location": {"type": "string", "description": "City name"}
  },
  "required": ["location"]
}
```